Repeat compaction under the Claude API beta `compact-2026-09-04` builds on the summary already in use. After adoption, the `compaction` block stays first on every later request. To summarize again, send the `compaction` field on a request whose `messages` start with the current block:

```json
"compaction": {"type": "summarize"}
```

The response holds a new block when a summary could be written. From that point only the newest block is sent, and the older one is discarded. A request carrying more than one `compaction` block is rejected with a 400.